To place new engineers in the right team, a mapping software company runs a loop that waits for each person to join Claude and then adds them to Engineering. The loop is fragile, and people sit unassigned until it runs.

The Admin API can attach the team to the invitation. In Claude Enterprise, teams like this are groups, and `POST /v1/organizations/invites` takes an optional `rbac_group_ids` field listing `rbac_group_`-prefixed IDs. The member is assigned to those groups when they accept. In the Python SDK:

```python
client = anthropic.Anthropic()

invite = client.organization.invites.create(
    email="newhire@example.com",
    role="user",
    rbac_group_ids=["rbac_group_01UvWxYzAbCdEfGhIjKlMn"],
)
```

A non-empty list means that the Enterprise Admin API key needs `write:rbac_groups` on top of `write:members`. The reason is that joining a group can grant the permissions attached to the group's roles.